**An access report that overstates who has a personal plugin**

A report built only from Plugins API data can name people who cannot actually use a member's plugin. Say the owner opened it to a group, and the Claude Enterprise organization has since disabled that kind of sharing in its claude.ai settings. The entry still comes back, looks unchanged, and grants nothing while the setting stays off. The same goes for entries aimed at all members or at named individuals. These entries are shares, so compare the shares list with the claude.ai sharing settings before concluding that someone has access.